A code reviewer at a job-posting rewriter asks the author to cite a specification for each thing the account-linking callback handles. The author can explain the error fields but not the `iss` value, which shows up on successes and failures alike.

Two standards cover it in Claude Platform OAuth. RFC 9207, authorization server issuer identification, is behind the `iss` parameter, which comes with every redirect to your app. RFC 6749, OAuth 2.0, covers the authorization code flow, the token endpoint, and error responses. A failed redirect involves both, as `auth.claude.com` returns `error`, `error_description`, `state`, and `iss` as query parameters on the redirect URI. Those errors, such as `access_denied` and `server_error`, are standard OAuth 2.0 errors, with `user_profile_already_linked` as the exception.

Claude Platform OAuth is prerelease beta software, so these behaviors can change, and it might not suit production use.